**Our organization has legacy zero data retention. Does attaching a customer-managed key to a Claude Platform workspace work any differently for us?**

It takes two extra actions. In an organization with legacy zero data retention (Legacy ZDR), the **Encryption key** option is not shown right away in the Claude Console. On the Data retention page, select the workspace first, then select **Standard data retention**, and **Encryption key** appears so you can choose your customer-managed encryption key (CMEK), such as a Google Cloud KMS key. After you click **Save**, you also have to click **Accept** on the data retention terms.

The usual warning holds: once attached, the key can't be removed from the workspace or replaced, and data it protects is unrecoverable if the key is deleted.